A logistics company has a freight-quoting assistant running on the hosted Claude Managed Agents service. The platform team now wants to run the agent server on its own infrastructure, and the developers fear that they will have to rewrite their client from scratch.

Self-hosted Claude Managed Agents is the option for running that server yourself, and a full rewrite isn't needed. A self-hosted server uses the same routes, the same event stream, and the same error format as the hosted service, so the SDK works with both. The team should still check the application against the known differences before moving it, since some hosted features are missing, some behave differently, and some need a server setting first.

Access has to be requested. The team gets self-hosted Claude Managed Agents by contacting its Anthropic account team.